**Two Bedrock clients in the Anthropic Ruby SDK**

*I thought `Anthropic::BedrockClient` was the only way to call Claude on Amazon Bedrock from Ruby. Now I see a "Mantle" class too. Which one do I pick?*

Pick by the Bedrock endpoint that you call. The Anthropic Ruby SDK has two Bedrock clients, each with its own gem dependency:

| Client | Use with | Required gem |
|---|---|---|
| `Anthropic::BedrockMantleClient` | the `bedrock-mantle` endpoint | `aws-sdk-core` |
| `Anthropic::BedrockClient` | the `InvokeModel` API on the `bedrock-runtime` endpoint | `aws-sdk-bedrockruntime` |

So an app calling `InvokeModel` on `bedrock-runtime` uses `Anthropic::BedrockClient` and installs `aws-sdk-bedrockruntime`. An app targeting `bedrock-mantle` uses `Anthropic::BedrockMantleClient` and installs `aws-sdk-core`.